**Questions and answers on the Zoom plugin's webhook server example**

The partner-built Zoom plugin in anthropics/knowledge-work-plugins contains, in its rest-api skill, an Express.js server that receives Zoom webhook events at `/webhook`.

**How can URL validation be tested by hand?**
Zoom validates an endpoint with a CRC, or Challenge-Response Check. The example imitates it with a curl POST to `/webhook` that sets `Content-Type: application/json`. The body contains `"event": "endpoint.url_validation"`, a `payload.plainToken` and an `event_ts`. The expected response repeats the token and adds its hashed form:

```json
{
  "plainToken": "test_token_123",
  "encryptedToken": "..."
}
```

**Which events tell the server that a recording or transcript is available?**
`recording.completed` signals a finished cloud recording, and `recording.transcript_completed` signals a ready transcript. The list of common events also covers users through `user.created`, `user.updated` and `user.deleted`.

**Which common events follow a meeting?**
They are `meeting.created`, `meeting.updated` (details changed), `meeting.deleted`, `meeting.started`, `meeting.ended`, `meeting.participant_joined` and `meeting.participant_left`.

**Where can the server be deployed?**
Four options are listed. Heroku takes a `git push heroku main`. AWS Lambda runs the code as a function behind API Gateway. Vercel and Netlify offer serverless functions. A self-hosted setup combines Nginx, Node.js and Let's Encrypt.

**How does the server report its own health?**
A `GET /health` route asks `checkDependencies()` whether things such as the database connection and external APIs are working. In the example that function is only a placeholder that returns `true`. A healthy result produces HTTP 200 with `status: 'ok'`, a timestamp and the value of `process.uptime()`. Otherwise the route returns HTTP 503 with `status: 'unhealthy'` and a timestamp.